Speed settings travel with a retried request. Say your app asks Claude for fast mode through `speed: "fast"`, gets a refusal, and lets the SDK try the next model on its list. The second request still asks for fast mode, and a model that doesn't offer it can cause that attempt to fail. Take the setting off for such a model. This carry-over is how client-side fallback, the beta Messages API middleware in the Claude SDKs, behaves.